# Decision guide: keep the requested model or move to the fallback model in a message thread

This guide covers server-side fallback on the Claude API combined with the SDK thread helper for message threads (beta). A thread stores a conversation on the server: a create request sends all of it, and a continue request sends only new messages. Each thread keeps one model, so a turn written by a fallback model isn't stored.

**How the helper reacts.** A `fallback_message` entry in `usage.iterations` marks a response that a fallback model wrote. On seeing it, the helper keeps the response and makes the next turn a create request with the full conversation. This differs from its ordinary replay, which happens once after a continue request returns `thread_not_found`, `thread_already_continued` or `thread_continue_in_flight`. In the fallback case no 404 error has to occur first. The new request retains your `model` and `fallbacks`.

**Option A: change nothing.** Choose this if you want the requested model to answer when it can. For as long as a fallback model keeps replying, every turn uploads the whole conversation in a new create request, since none of those turns is stored. Once the requested model answers, the helper resumes continue requests.

**Option B: switch models.** Choose this if the conversation can stay on the fallback model. The helper won't switch for you. Start a new thread from its params (`thread.params` in Python), set `model` to the value in the `fallback_message` entry, omit `fallbacks`, and use parameters that model accepts. The API stores that thread at once.

**Caching note for Option A.** Each time the helper resends earlier turns, their `cache_control` breakpoints are left out. Breakpoints in your newest messages, `system` and `tools`, along with the top-level `cache_control`, go out as you set them.